**`ref` going into and coming out of `validate_repository`**

`ref` is the optional half of the JSON body for `validate_repository` in the Claude Enterprise Plugins API; `repository_url`, the `https://` URL of a public github.com repository, is the required half.

```json
{
  "repository_url": "https://github.com/example-org/claude-plugins",
  "ref": "release-candidate"
}
```

It accepts a branch name or a full 40-character commit SHA. Omitted or `null`, it means the branch a synchronization would read, usually the default branch. The report repeats a branch name in its own `ref`, but shows `null` for a commit SHA, for an archive, and when the default branch was read with no branch named.